Any failure, whatever its cause, makes a social-media caption tool tell its users "try again now". Nadia suspects that this advice is right for some failures and wrong for others. The tool streams captions from Claude Opus 5.6 in Python.

The Claude API Python SDK separates two cases by exception class. `anthropic.APIConnectionError` means the connection was lost, and the response is to retry. `anthropic.RateLimitError` means the request was rate limited, and the response is to wait first and then retry. Two `except` clauses give each case its own message:

```python
try:
    with client.messages.stream(
        model="claude-opus-5-6",
        max_tokens=64000,
        messages=[{"role": "user", "content": "Caption our bakery photo"}]
    ) as stream:
        for text in stream.text_stream:
            print(text, end="", flush=True)
except anthropic.APIConnectionError:
    print("\nConnection lost. Please retry.")
except anthropic.RateLimitError:
    print("\nRate limited. Please wait and retry.")
```

Other API errors can be caught afterwards with `anthropic.APIStatusError`.